Short answers matter in a chat widget with little room for text. If replies there run long, there are two apparent options: reduce the effort setting, or write an instruction that asks for concise responses. Only the second is recommended for Claude Opus 5. That model's default user-facing responses can be lengthy, and a lower effort setting is an unreliable way of trimming them.